**Q: I manage a few engineers who use Claude Code. If they plan changes in plan mode, who signs off on the plan, and is there a record of it?**

Sign-off depends on risk. In Claude Academy's AI-native SDLC playbook, the engineer approves routine changes, and a change that your organization classes as higher risk goes to a tech lead or an architect. The classification is your organization's own. As for the record, the plan and its revisions are logged along with who accepted it. The approval comes before any code exists, because in Claude Code plan mode Claude can read the codebase but cannot edit files until the engineer accepts the plan.